`secret_store.kubernetes.service_account_token_file` is the path of the service account token that a self-hosted Claude Managed Agents server presents every time it logs in to HashiCorp Vault with the `kubernetes` method. Its default is `/var/run/secrets/kubernetes.io/serviceaccount/token`. The Vault role named in `secret_store.kubernetes.role` must be bound to the server's service account. `secret_store.kubernetes.mount_path` says where Vault mounts this login method and defaults to `kubernetes`; its AppRole counterpart, `secret_store.approle.mount_path`, defaults to `approle`. All of these keys apply only with `secret_store.type: hashicorp_vault`.